neimo., k-ID's regulatory research assistant for children's digital safety, grounds its answers in a structured knowledge base, according to its Claude marketplace listing. That knowledge base is maintained by k-ID's legal team. The listing draws an explicit contrast on this point: the answers are based on the maintained knowledge base "rather than generated from model memory."